A developer building a tutoring app on the Claude API has written a loop that resends refused questions to another model. He has heard that such retries can avoid paying twice to cache a long lesson history, but his requests send only the standard parameters and opt in to nothing.

What he wants is fallback credit, which is in beta and needs a beta header. On Claude Platform, beta headers are how a request gains access to experimental features and new model capabilities before those join the standard API.

He adds `fallback-credit-2026-07-01` to the first Messages API request and to the retry, using a supported model such as Claude Sonnet 5.5. The refusal returns a `fallback_credit_token`, which he places on the retry. To confirm the result, he reads `usage.fallback_credit` in the retry's response and looks for this value:

```json
{ "status": { "type": "redeemed" } }
```